The general counsel of a manufacturing company tried an AI tool some time ago and filed it away as a novelty. Her department now handles knottier matters, the business units want replies faster, and she cannot fill two vacancies. She is asking herself whether to look again or wait.

Anthropic makes the case for looking again in its guide "Claude for the legal industry". The guide argues that AI "has matured from a curiosity into a practical tool" that can help with all three pressures it identifies in legal work: more complex matters, clients who expect faster turnaround, and harder hiring. On timing, it says that firms and legal departments that adopt AI thoughtfully now will be better positioned for what comes next. The claim covers in-house departments like hers as well as law firms, and it carries a condition: the adoption has to be thoughtful.